Documentation Sync on API Changes is a workflow in the Claude Code Action solutions guide (`docs/solutions.md`) that keeps documentation current when API code changes. Its trigger is path-specific: it responds to pull requests that are opened or receive new commits (`synchronize`), filtered to TypeScript files under `src/api` and `src/routes`. The expected output is API documentation updated automatically along with the code changes.

```yaml
name: Sync API Documentation
on:
  pull_request:
    types: [opened, synchronize]
    paths:
      - "src/api/**/*.ts"
      - "src/routes/**/*.ts"
```